**Changed cache duration from 5 minutes to 1 hour mid-conversation on Claude Opus 5.5. One turn's cost jumped. Bug?**

Expected behavior. When a conversation already cached at 5 minutes gets its first turn at the 1-hour duration, the entire prompt is written to the cache again, one time.

Anthropic's test on Claude Opus 5.5 shows the scale: with a 100,000-token prompt, that switching turn cost $0.80 USD, while a turn that simply read the cache cost $0.02 USD of input. To avoid the spike, decide on the prompt cache duration when the conversation begins, based on how long the gaps between requests tend to be, and keep it for the rest of the conversation.